**`event_deltas[]` on the session-level stream**

`event_deltas[]` opts a stream into live previews, meaning text delivered while the model generates it. On the session-level stream of a Claude Managed Agents (beta) multiagent session, its reach ends at the primary thread, where the coordinator runs. Previews from child threads are delivered only on each child's stream and are never cross-posted to the session stream, whatever parameters the client passes. Watching a subagent live takes a connection to `GET /v1/sessions/{sid}/threads/{tid}/stream` for that thread.